**Q: I gather the main output of the earnings-analysis skill in anthropics/financial-services is a Word document and that a spreadsheet model is optional. Have I got that right, and what else is included?**

You have it right. The summary template of the earnings-analysis skill, in Anthropic's earnings-reviewer plugin, lists an 8-12 page earnings update report in DOCX format as a deliverable and marks an updated XLS financial model as optional. The other listed deliverables are 8-12 embedded charts, updated estimates with an old/new comparison, and a complete sources section with clickable hyperlinks. The report file follows this naming pattern:

```
[Company]_Q[X]_[Year]_Earnings_Update.docx
```